An error in Claude Code Desktop that ends in `isn’t supported. Use an iPhone or iPad simulator instead.` is the cue to update the app. Open **Claude > Check for Updates…**, then restart Claude Desktop. Version v18.35363.0 or later is required before the iOS Simulator pane, the live simulator view that is in public beta on macOS, can test tvOS apps on an Apple TV simulator or visionOS apps on an Apple Vision Pro simulator. The pane's general requirements, including macOS 15 or later and an Xcode install, still apply.